A `principals` entry for the control subject is required for the Claude Tag gateway sample to pass the console's connection check. The control subject identifies the reserved test agent that the check uses. Its entry carries this setting, so the control token maps to a principal without reaching any service:

```yaml
allowed_services: []
```

If the entry is missing, the control token gets 403 and the check reports that the gateway rejects everything. An `organization_principals` entry never matches the reserved control agent, so the exact pin is still needed when one is in use.